**Where Claude Code background sessions run**

Sending work to the background in Claude Code moves it out of the terminal you typed in. That holds for all three entry points: `claude agents`, `--bg`, and `/background`. A separate process hosts the sessions, one per user, launched when it is needed and able to outlive the shell that dispatched the work. That host process is called the supervisor, and it is why network configuration reaches background agents differently from a session running in your terminal.